Before JWTs from GitHub Actions can assert workload identity to the Claude API, Anthropic needs two pieces of information about the provider. The first is the issuer URL, which is the exact `iss` claim value in its JWTs, here `https://token.actions.githubusercontent.com`. The second is a JWKS source, which says how to get the public keys that verify the signatures. Any other OIDC identity provider is registered with the same two settings. The resource that holds them in Workload Identity Federation is the federation issuer, whose ID looks like `fdis_...`.